**One of my plugins isn't ready. Can I set its source type to `unsupported` as a stub in marketplace.json?**

You can't. In Claude Code, `unsupported` is a parse-time placeholder, and marketplace authors aren't allowed to write it themselves. A plugin entry's `source` tells Claude Code where to fetch that plugin, so it needs a real value, such as a relative path starting with `./` or a `github` source with its `repo` field.

If the placeholder appears in `plugins[i].source`, `claude plugin validate` reports an Error:

```
source.source: 'unsupported' is a parse-time placeholder and cannot be authored
```

Give the entry a real source, or leave it out of `plugins` until the plugin exists.